**Do I need a special command syntax to instruct Claude?**

*Question:* I've spent years with command-line tools, so I assumed Claude needs keywords or some formal syntax to understand a request. What's the format?

*Answer:* You can instruct Claude in English. Anthropic's Claude is used to "speaking" conversationally, so a prompt can be ordinary sentences, written the way you would explain a job to a person. For example: "Read the meeting notes below and list each decision that was made, with the name of the person responsible for it."

Conversational wording still needs to be precise. Claude has no context about you, your task, or your organization, so your English instructions should say very specifically what you want done.